**My plan for shutting down a Zoom bot is to call Leave first and stop the recording afterwards. Does that match the recommended order?**

It's the reverse of what the meeting-bots guide in the partner-built Zoom plugin for Claude does. There, a graceful disconnect begins by unsubscribing from raw data, then stops raw recording if it is active, and only then leaves:

```cpp
void Bot::leaveMeeting() {
    GetAudioRawdataHelper()->unSubscribe();

    auto recCtl = m_meetingService->GetMeetingRecordingController();
    recCtl->StopRawRecording();

    m_meetingService->Leave(LEAVE_MEETING);
}
```

A fourth step follows the `Leave` call: the bot waits for the Zoom Meeting SDK status callback `onMeetingStatusChanged(MEETING_STATUS_ENDED)`.